An investor has seen a strong mid-stage result and wonders how a forecast gets from that number to what the larger trial might show. In a report from the clinical-trial-forecast skill, found in Anthropic's anthropics/life-sciences GitHub repository, the answer sits at the top of the narrative. The skill's report style guide has the effect waterfall open it. The waterfall is a chain of bars running in this order: phase 2 delta, selection correction, haircuts, retention, true phase 3 effect, observed. The phase 2 delta is the effect seen in the earlier trial, and the selection correction is the winner's-curse adjustment. The narrative's stages then follow the waterfall's bars, so the investor can read the stages in the same sequence, with the data and modelling choice behind each adjustment.